# Troubleshooting: problems after a thinking migration on the Claude API

These entries cover symptoms that appear when Messages API requests move from extended thinking (a fixed `budget_tokens` value, `thinking.type` of `"enabled"`) to adaptive thinking (`thinking.type` of `"adaptive"`, depth set by `output_config.effort`), especially when the model changes too.

**The API returns a 400 error on Claude Opus 5.6.** Check whether the request still sends `"enabled"`. Every Claude 4.7 or later model rejects that type. Drop the budget and send adaptive settings, shown here as Python SDK arguments:

```python
thinking={"type": "adaptive"},
output_config={"effort": "high"},
```

**Thinking text is blank.** On Claude 4.7 and later models, empty thinking text is the default. Set `display` to `"summarized"` to receive text you can show.

**A request missed the prompt cache right after the change.** This is expected for the first request with the new configuration. The cached prompt includes the thinking settings, so a switch of thinking mode produces a miss.

**Input usage now includes earlier thinking after leaving Claude Haiku 4.5.** The models treat earlier thinking blocks differently. Claude Haiku 4.5 strips them, whereas Claude 4.6 and later models retain them in the context and bill them as input.

**Answers are cut off.** Read `stop_reason`. A value of `max_tokens` means the response reached its limit, which has to cover thinking as well as the answer. Two fixes are available: set a larger `max_tokens`, or reduce the effort level.